**First OAuth project, sorry if this is basic. I paused my debugger on the Claude callback, came back later, and the code no longer worked. Is there a timer?**

Yes. Claude Platform OAuth (beta) has two short-lived values in the approval flow, and each can be used once:

- **`request_uri`**: the pushed authorization request (PAR) endpoint returns it, and you pass it along when sending the browser to the approval page. It lasts 10 minutes.
- **Authorization code**: the `code` parameter on your callback, which you exchange for tokens. It lasts 5 minutes.

Exchanging an expired or already used code returns `invalid_grant`. With an expired or used `request_uri`, `auth.claude.com` displays an error page and doesn't redirect the browser. Start again with a new pushed authorization request.